Letting a prospect choose between a call and reading an attached report alone, with no pressure either way, is what makes a sample sales message count as Approachable. Passing along proprietary insights casts the sender as an expert, which earns the Confident label. Both energy ("informative, not pushy") and formality ("professional but not stiff") are rated medium. These annotations describe the fictional follow-up email in before-after-examples.md, from Tribe AI's Brand Voice plugin for Claude Cowork.